**My platform isn't Bedrock, Google Cloud, Claude Platform on AWS or Claude Platform itself. Who do I talk to about offering EFS?**

Go to your cloud provider's account team. That is the contact for any platform where Enterprise Frontier Safeguards (EFS) can be offered other than Claude Platform, Amazon Bedrock, Claude Platform on AWS and Claude Models on Google Cloud, which each have setup steps to follow.

Plan around two limits. EFS for customer traffic is in beta, and it covers select models instead of the full lineup on every platform. On Amazon Bedrock (bedrock-runtime), for example, the Messages API supports it for Claude Fable 5.2, Claude Fable 5.1 and Claude Fable 5. Your company also needs Anthropic's approval to offer EFS.